An infrastructure lead at an insurance software company has Claude Code authenticating through Workload Identity Federation, using variables such as `ANTHROPIC_FEDERATION_RULE_ID` and `ANTHROPIC_IDENTITY_TOKEN`. He now wants every one of those sessions to follow the same permission rules and is deciding where to define them.

Endpoint-managed settings are the right channel. These are settings deployed directly to devices through MDM configuration profiles, registry policies, or managed settings files such as `managed-settings.json`.

The alternative, server-managed settings, lets Owners on Teams and Enterprise plans configure Claude Code from the claude.ai console, and clients fetch that configuration from Anthropic's servers. That settings fetch doesn't use federation credentials, so organizations on federation should deliver policy through the endpoint-managed route. The federation variables themselves stay out of the managed `env` block and go in the shell or service that starts Claude Code.